**Side by side: raw non-streaming and raw streaming calls in the Anthropic C# SDK**

A raw response gives C# code access to the HTTP layer of a Claude API call: status code, headers and raw body. You request one by adding `WithRawResponse` ahead of the method call, and this works for any HTTP method call on a client or a service. What you do next depends on whether the call streams.

| | Non-streaming | Streaming |
| --- | --- | --- |
| Method | `Messages.Create` | `Messages.CreateStreaming` |
| Way to typed data | `Deserialize()` | `Enumerate()` |
| Result | A `Message` | An `IAsyncEnumerable` |
| Consumed with | `await` | `await foreach` |

In both snippets, `client` is an `AnthropicClient` and `parameters` is the request built earlier.

```csharp
using System;
using Anthropic.Models.Messages;

var response = await client.WithRawResponse.Messages.Create(parameters);
Message deserialized = await response.Deserialize();
Console.WriteLine(deserialized);
```

```csharp
using System;

var response = await client.WithRawResponse.Messages.CreateStreaming(parameters);
await foreach (var item in response.Enumerate())
{
    Console.WriteLine(item);
}
```

Only the first snippet names the `Message` type, so only it imports `Anthropic.Models.Messages`. The deserialization step is there if you need it, and code that is interested purely in HTTP details can leave it out.

Those details sit on the raw response object. `response.StatusCode` holds the HTTP status and `response.Headers` holds the response headers. For anything that calls for the .NET object itself, `response.RawMessage` returns the raw `HttpResponseMessage`.